If Claude's WebFetch is blocked, a PDF at an HTTP(S) address can still be downloaded to the user's own computer by a local plugin. Once it has arrived, the file can open right away in an interactive viewer, where it can be filled in, signed, have its pages managed, or be used for extraction and analysis. The Claude marketplace listing for PDF Tools describes this capability under its URL-to-PDF workflows.